**Add Claude to the tool as a member** is the Claude Tag step that gives Claude an account in a tool other than GitHub. In the tool's member or user settings, invite Claude's email address (such as `claude@yourcompany.example.com`), open the invitation from Claude's inbox, and finish creating the account, including a password. Assign the narrowest role that covers the work, read-only where the tool offers it. For a tool with service accounts, create one in its admin settings instead of inviting the address, scoped read-only or to the specific project.